**If Claude's message contains a tool call, isn't that enough reason for my code to execute it? I'm handling some calls myself next to the SDK tool runner.**

The presence of a call isn't sufficient. First verify that the stop reason is `tool_use`. A turn can instead end with `schema_enforcement_failed`, which models later than Claude 5.5 can report when a response doesn't match your schema, and the beta tool runner normally doesn't run that turn's calls.

TypeScript and PHP have a related trap. If you add the failed turn as the last message through `pushMessages()` or `setMessagesParams()`, the runner executes its tool calls, so leave that turn out.